Someone whose only address is at @gmail.com, @yahoo.com or @hotmail.com cannot be the one to set up a Claude Team plan account, because the creator has to use a business email address. A colleague with a public-domain address can still join later, provided that domain has been added to the organization's permitted domains. A founder might therefore register with a company address and then permit @gmail.com for a teammate on the same Team plan.